**Q: Can I count on the side panel always being there for my MCP App? What happens to a fullscreen request if it isn't?**

You can't count on it. The side panel, which places an MCP App beside the Claude conversation, isn't available in every organization or every conversation. Where it's missing, a fullscreen request that comes from a click or key press in your app opens the app full screen, provided that Claude offers that mode. Where a side panel does exist, the same request opens the panel instead. The app reads the `fullscreen` display mode in both placements, so lay out by the container's size rather than by the mode.